Before approving a new add-on for her team's Claude setup, Aisha, an operations lead, wants a full inventory of what it contains so she can tell the developers which parts apply to them.

The add-on is the AWS Startups Solution Architecture plugin from the Claude marketplace, built by the AWS Startups Solution Architecture team. It includes six skills:

- agentcore-patterns
- cost-regression-check
- hcls-stack-check
- multi-tenant-isolation
- self-hosted-llm-batch-inference
- self-hosted-llm-serving

Each skill targets a particular situation. For example, cost-regression-check concerns infrastructure changes at companies with a fixed monthly AWS ceiling, and the two self-hosted-llm skills cover offline batch inference and online serving respectively. Aisha can pass these six names to her developers and ask which ones match the work they have on AWS.